**Q: I found `~/.claude.json` in my home directory. I figured that's the main Claude Code settings file, so is that where I edit my preferences?**

No, that one is different. Claude Code reads settings from four files: `~/.claude/settings.json`, `.claude/settings.json`, `.claude/settings.local.json` and `managed-settings.json`. The file `~/.claude.json` is a fifth, which Claude Code writes for itself, and you don't need to edit it.

It contains your account details, MCP server configurations, per-project state such as trust decisions, and the global config keys that the `/config` command writes for you.

The names are easy to mix up. Personal preferences such as theme, default model and your own permission rules belong in `~/.claude/settings.json`, inside the `.claude` folder.